# Design note: data handling in an Anthropic-hosted Claude Code cloud session

**Where work executes.** By default, a Claude Code cloud session runs its shell commands and file edits in an Anthropic-managed virtual machine (VM). An organization can instead route sessions to a self-hosted environment, which runs on infrastructure the organization controls, although some data still goes to Anthropic. The points below describe the Anthropic-hosted case.

**Repository scope.** Claude accesses the repository in which you start the session. Repositories that you have connected but have not started a session in are not accessed.

**Code and transcript.** The repository is cloned into the session's isolated VM. Anthropic stores the session transcript so that you can come back to the session later. The retention and usage policies for your account type govern the code and session data, and prompts, code changes, and outputs fall under the same data policies as local Claude Code usage.

**GitHub credentials.** These are kept encrypted on Anthropic's servers and never enter the VM. GitHub traffic from the VM passes through an Anthropic proxy, and that proxy attaches the credentials on the server side.

**Outbound network traffic.** Traffic leaving the session's VM goes through a security proxy, whose purposes are logging and abuse prevention.

As an illustration, suppose a developer has connected two repositories, a web app and a billing service, and starts a cloud session in the web app. The web app is cloned into the VM, the billing service is not accessed, and GitHub requests from the VM receive their credentials at the Anthropic proxy.